Twenty minutes into a job, a podcast producer realizes that the agent writing show notes is working through last season's episodes. Her instinct is to type "stop, wrong season" and pull the service account's access.

Pulling access won't end the run. The job is a Claude Managed Agents session on Claude Models on Google Cloud (Anthropic managed), the Claude API that Anthropic runs behind a Google Cloud project, where access is checked at creation and not while a session runs. Stopping it takes three steps:

1. Send the session a `user.interrupt` event, and don't send a `user.message` event after it.
2. Wait until the session's status is `idle`.
3. Archive or delete the session if it's no longer needed.

The last step is conditional, so the producer can leave the idle session in place if she still has a use for it.